**Q: What does a report-pack delivery look like when it lands? One message or several?**

One message. The report-pack skill in Anthropic's Small Business plugin tells Claude to deliver in a fixed order: first the pack summary, then the context from the `business-pulse` skill in two or three lines, then the workbook. Sending two separate deliverables is forbidden, because a pack and a pulse arriving apart are two things to read, while together they are one briefing. The skill's example is Ray Okonkwo at Okonkwo Mechanical, whose Monday pack shows revenue by crew versus last year, AR aging, and labor as a percent of revenue. Under it sit cash at USD 61,400, two invoices past 60 days, and one van still down.